A newly fetched checkpoint (signed commitment to the entries) of the Access Transparency transparency log, in beta, needs a valid signature from each key that the Published key fingerprints table lists as signing on the fetch date. Three adjustments apply:

- Keys whose algorithm you do not support are left out.
- Before February 12, 2027, the ML-DSA-65 key is left out too.
- On the switch date of a planned rotation, the required ECDSA key is the old one or the new one, whichever the checkpoint names.